**Q: My understanding is that a position with no cost basis gets flagged in the rebalance review rather than quietly left out. Correct? And what about old marks or double counting?**

Correct. In the data-sanity gate of the `portfolio-rebalance-review` skill in Claude for Financial Advisors, the Completeness check flags a position missing cost basis, quantity or an asset-class/sleeve tag instead of silently excluding it from drift or tax calculations. Staleness flags a mark whose as-of date is materially older than the rest of the portfolio, which is common for private or illiquid holdings priced less often. Duplication flags exposure that may appear more than once: a fund-level position pulled alongside its lookthrough decomposition (the fund broken into its underlying constituents), or a held-away account already visible through the primary connector.